Bars that go both up and down need a zero line, and any chart with values below zero needs y limits that take those values in. Matplotlib itself can plot negative numbers, so the limit check and the zero line are what remain for Claude to handle. The advice comes from the graphing skill in the claude-tag-data-viz plugin for @claude.